**Admin and Billing roles on the Linked platforms page**

The Admin and Billing roles in a customer's Claude organization give control over apps connected through Linked billing (Claude Platform, beta). On the Linked platforms page of the Claude Console, https://platform.claude.com/keys/linked-platforms, a member holding either role sees what an app has cost this month. Clicking the app offers **Set spend cap** or **Edit spend cap** for its monthly amount. Clicking the app and then **Unlink** disconnects it after a confirmation in the dialog box.